`save_db()` and `load_db()` persist the Python class `SummaryIndexedVectorDB` in the Claude Cookbook retrieval augmented generation (RAG) guide published July 2, 2024. The first creates the target directory if needed and pickles one dict with three entries: `embeddings`, `metadata` and `query_cache`, the last serialized as JSON. The second reads the file with `pickle.load` and turns the cache back into a dict with `json.loads`.

```python
def save_db(self):
    data = {
        "embeddings": self.embeddings,
        "metadata": self.metadata,
        "query_cache": json.dumps(self.query_cache),
    }
    os.makedirs(os.path.dirname(self.db_path), exist_ok=True)
    with open(self.db_path, "wb") as file:
        pickle.dump(data, file)
```